Setup for programmatic tool calling, where Claude's code calls your tools from a code execution container, happens in the `tools` array of a Claude API request. One entry is the code execution tool, at version `code_execution_20260120` or later. The other is a custom tool with `name`, `description`, `input_schema` and `allowed_callers`. In Python:

```python
tools=[
    {"type": "code_execution_20260120", "name": "code_execution"},
    {
        "name": "query_database",
        "description": "Execute a SQL query against the sales database. Returns a list of rows as JSON objects.",
        "input_schema": {
            "type": "object",
            "properties": {
                "sql": {"type": "string", "description": "SQL query to execute"}
            },
            "required": ["sql"],
        },
        "allowed_callers": ["code_execution_20260120"],
    },
]
```